More of the organizations that run critical software should be able to examine their systems as a skilled attacker would, using models with the capabilities of Claude Mythos: that is the reason Anthropic gave for continuing to widen access. Defenders received the capability first through Project Glasswing, a limited access program. Writing on October 6, 2026 about the experiences of Comcast and Booz Allen, Anthropic said further expansion will come by way of its new Cyber Verification Program, abbreviated CVP.